**Pre-upload checklist for a custom Agent Skill**

Run these checks before uploading a custom Agent Skill, a directory built around a `SKILL.md` file, through the Skills API. The examples use a custom `pdf-processing` Skill rather than Anthropic's pre-built `pdf` Skill, and the behavior described applies on supported models such as `claude-sonnet-5-5`.

**1. Would a real request match the description?** Claude fetches `SKILL.md` from the filesystem with bash when a request matches the `description` in the YAML frontmatter. The body stays out of the context window until then, so the description itself has to say what the Skill does and when to use it.

**2. Does the body teach procedure?** Workflows, best practices and guidance belong in the body. A Python quick start is a good model:

````markdown
## Quick start

Use pdfplumber to extract text from PDFs:

```python
import pdfplumber

with pdfplumber.open("document.pdf") as pdf:
    text = pdf.pages[0].extract_text()
```
````

**3. Is every bundled file referenced?** Claude accesses bundled files (Level 3 content) only when they are referenced. This line lets Claude open the form guide with one more bash command:

```markdown
For advanced form filling, see [FORMS.md](FORMS.md).
```

Mention scripts in the instructions as well, since Claude executes the scripts that the instructions name through bash.

**4. Is Claude being asked to write code that could ship as a script?** A bundled script uses far fewer tokens than equivalent code generated during the task. When Claude runs `validate_form.py`, its source never reaches the context window, and tokens go only to the output, such as "Validation passed" or a specific error message.